# Design note: a task-board MCP App for Claude

**Goal.** Our MCP server will render a task board as an MCP App, meaning interactive UI shown inside a Claude conversation.

**Layout.** The board has many columns and needs more room than the conversation gives it. Claude can show an MCP App in the side panel, next to the conversation, or full screen. The side panel is not offered to every organization.

**Claude acting on the board.** When a user says "select the overdue rows," Claude should change the selection on screen. App tools serve this purpose: the app's UI registers tools, and Claude calls them to alter what the app shows. They work only with a connector backed by a remote server, and only in organizations that have access.

**The board talking to Claude.** A "Plan my week" button uses the messages capability, in which the app sends Claude a message when someone clicks.

**Export.** An export button uses downloads to save a file from the app to the user's device.

**Before we build.** The side panel and app tools are two of the capabilities limited by organization. Entry points and embedded websites in custom connectors are the others. We check our organization's access first, using the steps on each capability's page.

**Testing.** We test in the unified Claude experience, which brings chat and Cowork together, and we don't treat its presence as proof of access. The example servers from the MCP Apps repository can't stand in for app tool tests, because Claude Desktop runs them locally. We add our own server as a custom connector, through a tunnel while it runs on a laptop.